**Can I define my Claude Managed Agents setup in Terraform, and will it get rebuilt for each session?**

You can, and it won't be rebuilt. The Anthropic Terraform provider has eight resource types covered here for Claude Managed Agents: `anthropic_beta_agent`, `anthropic_beta_environment`, `anthropic_beta_vault`, `anthropic_beta_vault_credential`, `anthropic_skill`, `anthropic_beta_memory_store`, `anthropic_beta_memory` and `anthropic_beta_deployment`. The types with `beta_` in their names call beta APIs.

These are long-lived objects. You create them one time, and they persist from one session to the next. They land in whichever workspace the provider acts in. On the Claude API, the credential generally decides that workspace: a workspace-scoped Developer API key, for instance, acts in the workspace it is scoped to.